Session transcripts in Claude Managed Agents remain until you delete them, since sessions are stateful resources. Zero data retention (ZDR) eligibility does not extend to Managed Agents, apart from self-hosted Managed Agents under Legacy ZDR. Self-hosted workers themselves are offered in beta on two platforms, Claude Platform on AWS and the Claude API, under the beta header `managed-agents-2026-04-01`.